Unless told otherwise, a Claude Code slash command runs on the model inherited from the conversation. An author can instead pick the Claude model that executes a particular command by writing one of three values, `haiku`, `sonnet` or `opus`, in the command file's YAML frontmatter. The optional string field that holds this choice is called `model`, as documented in the plugin-dev plugin's frontmatter reference.

```yaml
---
description: Format code file
model: haiku
---
```